**One routine for any server you connect to Claude Code**

Whichever MCP (Model Context Protocol) server you attach to Claude Code for extra tools, the order of work stays constant: register it, verify that it connected, and put it to use in a session. Cleaning up afterward is your choice. Certain servers require something additional along the way, and a browser sign-in is one example. In the Claude Code CLI, registration is done with `claude mcp add`, verification with `claude mcp list`, a session starts with `claude`, and the optional cleanup uses `claude mcp remove`.